Two signs suggest that a single prompt to Claude is no longer enough. The task has become complex and carries many constraints, or Claude follows the stated requirements only some of the time, for example by slipping emojis into an article that was meant to have none. In either case a developer can divide the work into smaller requests that run in order, which is a chaining workflow.